**Adding bash or a text editor to a web agent**

Giving a web-browsing agent a shell or a file editor brings extra token costs, since the bash tool and the text editor tool are each counted on their own. The same is true of the computer use tool and of custom tools written by the developer. None of these are included in the overhead of the Claude API's browser use tool, `browser_toolset_20260801`, when they run alongside it.